A `uprof_` ID identifies a Claude Platform user profile, and inference requests carry it to attribute them to an end customer. Once the profile is deleted, the ID doesn't fail on inference right away. Requests that carry it can still succeed for up to about 10 minutes. Past that window, platforms that check the ID on every request reject them with a `400`. Whichever platform you use, stop sending the deleted ID.